"No answer is not negative answer" is a grader check for evals of Claude applications. It asks whether the grader tells apart a model asserting a negative, such as "no vulnerabilities found", from a model failing to produce any answer because the output was empty, crashed, truncated or unparseable. If both receive one label, a runner that errors on every input scores identically to one that carefully found nothing. The check matters in detection, classification and retrieval evals where "none" is a valid answer.